**Q: I've built the attendee side of a macOS Zoom Meeting SDK app already. I assume starting a meeting as the host works the same way, with just a signature, a meeting number and a passcode?**

No, the host flow calls for more. In the macOS Join/Start Pattern from the Zoom plugin in Anthropic's knowledge-work-plugins repository, the start (host) flow begins with the backend providing two things: the host's `ZAK` token and a role-aware signature. The start flow then executes with the host token.

The attendee flow, by comparison, gets a short-lived signature from the backend and joins with the meeting number and passcode, and its steps do not mention a `ZAK`. Both flows depend on the backend for the signature, but only the host flow lists the `ZAK` and describes its signature as role-aware.